An Enterprise Managed Auth access token can have a short lifetime, such as one hour. When it expires, Claude exchanges a new identity assertion, a signed JWT, at your authorization server, and the user doesn't have to do anything. Enterprise Managed Auth is available on Claude Team and Enterprise plans and lets an organization connect its users to an MCP connector without sending each one through an OAuth consent screen.